**Q: I just created my OAuth app for Sign in with Claude, and my coworker can't log in. It works fine for me. What did I miss?**

New apps for Sign in with Claude (currently in beta) begin in testing, a state in which only listed test users can sign in. You're on that list automatically because you created the app. Your coworker isn't, since colleagues have to be added like anyone else.

In the Claude Console, open the app's **Settings** tab and go to **Test users**. Type the email address of your coworker's Claude account, click **Add**, and repeat for anyone else who needs access. Finish with **Save changes**.